**Q: My Managed Agents response shows a `type` on each toolset `configs` entry that I never sent. Was my request missing a required field?**

No, your request was fine. In Claude Managed Agents, each per-tool override in the `configs` array of `agent_toolset_20260401` identifies its built-in tool by `name`, and `type` carries that same value. Requests may leave `type` out because the server infers it. Responses always include it, so you will see it whether or not you supplied it.

Both of these entries are valid in a request and mean the same thing:

```json
[
  { "name": "web_fetch", "enabled": false },
  { "name": "web_fetch", "type": "web_fetch", "enabled": false }
]
```

Pick one form for a given tool; the second matches what a response shows.